If a Claude Enterprise member's laptop is lost or stolen, whatever is already saved on it remains there after an administrator signs the member out. A computer's link to Cowork survives too. Neither on-device content nor Cowork links are among the things ended by the Admin API's member sign-out request, the beta endpoint `POST /v1/organizations/users/{user_id}/sign_out`.